Bain & Company and Anthropic announced a global partnership on August 25, 2026. Its stated aim was to help enterprises move from AI experiments to deployments that produce measurable business results. The arrangement joins Anthropic, the company behind the Claude models, with Bain, a firm that advises clients on business transformation and AI deployment and that had already rolled out Claude to its own employees.